**Telling the Compliance API which project document to delete**

To choose the project document that gets deleted through the Claude API's Compliance API, a caller puts the document's ID into the request URL. The ID is a string in tagged form, and `claude_proj_doc_abc123` shows what one looks like:

```
DELETE /v1/compliance/apps/projects/documents/claude_proj_doc_abc123
```

This URL segment is the path parameter named `document_id`, the single path parameter that the Delete project document endpoint takes. The endpoint performs a permanent hard delete, so the ID has to be the right one.